A new hire on a software company's strategy team is handed four jobs in his first month: compare the company's results with its peers, estimate how large a market is, help pick a supplier, and contribute to next year's direction. His company is an IDC customer, and he asks which tool covers this kind of work. IDC Quanta does. It is an AI-powered technology intelligence platform that gives customers access to IDC's proprietary forecasts, market data and research. Anthropic's October 28, 2026 article on IDC lists four things Quanta enables customers to do in Claude: benchmark performance, size markets, choose vendors and shape strategy. The method is the same for each. He describes the question he is working on, and Claude answers it using IDC's intelligence.